**`BetaManagedAgentsEventParamsOfUserInterrupt` and three related Go constructors**

`BetaManagedAgentsEventParamsOfUserInterrupt` was a beta union constructor in the Claude Go SDK whose sole argument was a one-value type. Go SDK v2 (Claude API version `2026-10-21`) removes it, together with three constructors of the same kind: `BetaManagedAgentsMultiagentRosterEntryParamsOfBetaManagedAgentsMultiagentSelfs`, `BetaManagedAgentsCredentialNetworkingParamsOfUnrestricted`, and `BetaOutputBehaviorParamOfCreateNew`. The replacement is to set the union's field to a pointer to the empty struct:

```go
anthropic.BetaManagedAgentsEventParamsUnion{
	OfUserInterrupt: &anthropic.BetaManagedAgentsUserInterruptEventParams{},
}
```